A controller at a construction company finds Claude spend reported under a charge code that his accounting system closed months ago. He had assumed a dead code would be refused automatically.

The code is a project tag value, part of the project tags beta on Claude Enterprise. Claude doesn't validate these values, and nothing compares them with an organization's finance systems. What an Owner can do is narrow the choices: when creating the tag, selecting "Predefined values only" under Allowed values makes users pick from a list, whereas "Any value" lets them type their own. Even the list is only as accurate as what was loaded into it, so matching it to the ledger is the company's job. New codes can be added on the Project tags page with "Add values" or "Import CSV."